Amara, a backend engineer who uses Claude Code in screen reader mode, followed a teammate's setup notes. One step said to run this command for a steadier display:

```
/tui fullscreen
```

She ran it in an ordinary session, got a message back, and nothing else changed. She wondered whether her install was broken.

It is working as designed. In screen reader mode, Claude Code always renders as plain scrolling text, and the single exception is an attached background session. Running `/tui fullscreen` in any session other than that one makes Claude Code print an explanation instead of switching to fullscreen rendering, the mode where scrolling happens inside Claude Code with the mouse or PageUp. Amara can skip that step in the notes, because the advice about moving to fullscreen doesn't apply in screen reader mode.